**Platform note: EFS storage settings across three platforms**

An organization that runs Enterprise Frontier Safeguards (EFS, in beta) on more than one platform will find the same two settings on each workspace's **Enterprise Frontier Safeguards** card, with different rules for the second.

**Sealed Safety Data storage** decides where Anthropic sends Sealed Safety Data, the encrypted prompts, responses, and model reasoning. It's mandatory, and your own storage is the only choice it offers.

**Safety Case and Transcript storage** decides where Anthropic sends Transcripts (readable copies of prompts and responses) and Safety Cases (records of identifiers and details that refer to Transcripts). When it reads **Not copied to your storage**, Anthropic isn't copying them to your storage. Whether you must set it depends on the platform:

- **Claude Platform:** optional. If you leave it without a bucket, your team gets Safety Cases only when your organization has access to the Safety Cases API.
- **Claude Platform on AWS:** required by EFS.
- **Claude Models on Google Cloud (Anthropic managed):** required by EFS.

A configuration that's valid on Claude Platform, with no bucket for Transcripts and Safety Cases, therefore doesn't carry over to the other two.

Failure behavior for this second setting is also tied to platform. On any of the three, you stop receiving Transcripts and Safety Cases in that bucket for as long as Anthropic can't write to it. On Claude Platform and Claude Platform on AWS, a failure limited to this storage leaves requests unblocked.